The Share dialog of a Claude plugin is also where its owner stops sharing it. Click the "..." button next to the plugin, select "Share," and click the "x" beside the person or group to remove. The plugin leaves their list right away. Access ends in two other cases as well: deleting the plugin removes it for everyone it was shared with, and anything shared with a member is removed automatically when that member leaves the organization. Sharing with people is on Team and Enterprise plans, and sharing with groups is on Enterprise only.